**No shell session rides along with an API request**

Between two requests to the Claude API, nothing about the shell that has been executing Claude's commands is carried over by the API. A developer deciding whether to open the shell at launch or at the first command, or how long to leave it running, makes those choices in application code. The timing of a restart is settled there too. This follows from the API being stateless, and it applies to any implementation of the bash tool, `bash_20250124`.